**`auto` on custom tools relies on name and description**

The `auto` permission policy lets the server allow a tool call, deny it, or ask you. On a custom tool in Claude Managed Agents (beta), the server relies on the tool's name and description, so write a description that states what the tool changes. A tool named `add_ticket_note` does this with one sentence:

```python
"description": "Add an internal note to one support ticket and return the note ID."
```